**Q: My customer has approved my app through Linked billing. What's the minimum I add to a Messages call in Python so they get charged instead of me?**

Add three things, sending the request as your operator service account. Name the user profile that holds the customer's connection, which the Python SDK sends as the `anthropic-user-profile-id` header. Put `billing_policy` in the body with `bill_to` set to `"user_profile"`. Include the `user-profiles-billing-2026-10-01` beta header, since Linked billing is in beta on the Claude API.

```python
import anthropic

client = anthropic.Anthropic()

message = client.beta.messages.create(
    model="claude-opus-5-6",
    max_tokens=1024,
    messages=[{"role": "user", "content": "Hello, Claude"}],
    betas=["user-profiles-billing-2026-10-01"],
    user_profile_id="uprof_01HV9Z",
    billing_policy={"type": "billing_policy", "bill_to": "user_profile"},
)
```

Replace `uprof_01HV9Z` with the profile ID you stored for that customer.